**Briefing: Legora's session at Code with Claude**

"What legal agents inherit from coding agents: lessons from Legora" is a session from the Code with Claude event. The speaker was Jakob Emmerling, a Staff Software Engineer at Legora, and his subject was the company's legal-AI agent and the debt that its design owes to coding agents.

Emmerling organized the talk around three patterns that shaped the agent. One covers what Legora could reuse from coding agents. A second covers what the company had to translate. The third covers what it had to invent. The three verbs describe decreasing degrees of inheritance: reuse takes something over from coding agents, translation carries it across in a changed form, and invention supplies what coding agents did not provide.

The session description also names the parts of the product where this thinking was applied. By that account, Legora rebuilt three capabilities around coding-agent principles:

- document editing
- linting
- bulk review

Alongside Emmerling's account of that rebuilding work, the session included a live demonstration of Legora's agent, and a recording of the session is offered on its page at claude.com.